**Manifest parameters for keyless Foundry sign-in**

`gateway_auth_source=entra` is one of five manifest URL parameters that enable keyless Microsoft Foundry sign-in in Claude for Microsoft 365. Once it is set, the Claude Office add-in ignores any `azure_api_key` that it receives. The full set is:

| Parameter | Value |
| - | - |
| `azure_resource_name` | The Foundry resource name |
| `entra_sso` | `1` |
| `graph_client_id` | The application (client) ID of the Entra app registration |
| `entra_scope` | `https://cognitiveservices.azure.com/.default` |
| `gateway_auth_source` | `entra` |

The URL should not include `azure_api_key`.